A bicycle shop owner saved several AI assistant answers about commuter bikes. His shop is recommended first in some and further down in others, and he wonders whether he can announce that he ranks first in AI. The skill that fits his question is `ai-visibility-answer-position`, part of the AI Visibility - Automations.app plugin in the Claude marketplace. The plugin's listing states the skill's job this way: "Classify documented recommendation placement without claiming a universal AI ranking." The skill sorts out where a recommendation was placed in the answers on record, and it stops short of declaring a rank that holds for AI in general. For the owner, that means a classification of placements in his saved answers, and no support from this skill for the announcement he had in mind.